**curl one-liner to delete an environment, please**

I have an Anthropic API key in `ANTHROPIC_API_KEY` and I'm calling `api.anthropic.com` directly. What's the command, and how do I pass the key?

**Answer:** Pass the key as a bearer token in the `Authorization` header, and call the Claude API's beta Delete Environment endpoint with `-X DELETE`:

```bash
curl https://api.anthropic.com/v1/environments/$ENVIRONMENT_ID \
    -X DELETE \
    -H 'anthropic-version: 2026-10-21' \
    -H 'anthropic-beta: managed-agents-2026-04-01' \
    -H "Authorization: Bearer $ANTHROPIC_API_KEY"
```

Set `ENVIRONMENT_ID` first to the ID you want removed, which looks like `env_011CZkZ9X2dpNyB7HsEFoRfW`. The `Authorization` line uses double quotes so that the shell expands the variable. On success you receive HTTP 200 with JSON whose `type` is `"environment_deleted"`. This command targets the Claude API host; Claude Platform on AWS and Google Cloud (Anthropic managed) use other URLs and credentials.